**Q: Can a plugin I install turn a permission deny into an allow on a managed Claude Code setup?**

No. At `tool.check`, the sec-default mod (Claude Code's security default for organizations) lets a person's plugin only tighten a verdict, except for the plain prompt where no permission policy is set. A deny, and every other ask whoever answers it, holds whole over the user tier, where your plugins run.

If your plugin rewrites the verdict without tightening it, meaning a more permissive decision, or the same decision under another reason or with what it names changed, the dispatch is run again past the user tier. That verdict, as the engine gave it, is the answer unless the chain's answer is the stricter one.